# Worked example: connecting an IP management system to ip-legal

Suppose an in-house IP counsel set up the `ip-legal` plugin from anthropics/claude-for-legal by running its cold-start-interview skill, which wrote their practice profile. At the close of that interview, the skill had Claude show a summary, ask "What did I get wrong?" and offer a test: running a proposed mark through clearance, or viewing the portfolio register. No IP management system was connected then, so one conditional offer did not apply. The skill has Claude offer to bulk-load the register and surface upcoming renewals only when such a system is connected.

Later the counsel connects two MCPs, meaning connectors to outside tools: one for the IP management system and one for Slack. To make the plugin notice without repeating the full setup, they run:

```
/ip-legal:cold-start-interview --check-integrations
```

This re-runs the availability check for the IP management system, patent research, legal research, document storage and Slack. It then updates `## Available integrations` in the practice profile and asks no interview questions.

Assume a tool call to the IP management system succeeds, while the Slack connector is declared in `.mcp.json` but no call to it has been tested. Under the skill's rules, the IP management system is reported ✓, because a call really went through. Slack is marked ⚪, for configured but untested, with one line explaining how to confirm it. Claude is told never to give Slack a ✓ on the strength of its `.mcp.json` entry, since that would mislead the counsel into believing something is wired up when it isn't.